Kofi has a weather tool installed as a command-line program that speaks MCP, the open standard Claude Code uses to connect to external tools. It has no web address. It needs an API key argument and a cache folder set through an environment variable, and he wants to register all of that in one step.

Claude Code's `claude mcp add-json` command accepts a stdio server, one defined by a command and not a URL, as a JSON configuration:

```bash
claude mcp add-json local-weather '{"type":"stdio","command":"/path/to/weather-cli","args":["--api-key","abc123"],"env":{"CACHE_DIR":"/tmp"}}'
```

The `command` field holds the path to the program, `args` lists its arguments, and `env` sets `CACHE_DIR`. The name `local-weather` comes before the JSON. Kofi must escape the JSON properly for his shell and keep it within the MCP server configuration schema. Running `claude mcp get local-weather` verifies that the server was added.